**Q: Several of us have the same plugin enabled on claude.ai, and it gets in the way in one particular repo. Can the repo itself keep it out of our Claude Code terminal sessions?**

Yes. A plugin synced from claude.ai has the id `<name>@synced`, and you can set that key to `false` under `enabledPlugins` in the project's committed `.claude/settings.json`:

```json
{
  "enabledPlugins": {
    "<name>@synced": false
  }
}
```

That file reaches everyone who clones the repository, so the plugin stays out of the project's Claude Code terminal sessions. It's the same key that `claude plugin disable <name>@synced` saves at user level, placed in project settings instead. A plugin that your organization marks as required on claude.ai can't be turned off individually.